A support-tools developer has a Claude Code plugin that looks up tickets through an MCP server. He wants all of his test cases to receive canned ticket data instead of live records.

`claude plugin eval` (Claude Code v2.1.269 or later) supports suite-wide MCP mocks in the optional `evals/mocks/<server>/` directory:

```text
evals/mocks/<server>/
├── <tool>.md
├── _server.md
├── _tools.json
└── fixtures/
```

Each `<tool>.md` mocks one tool, and its body is the tool result. The optional `_server.md` defines one agent that answers several tools. The optional `_tools.json` is a saved `tools/list` response that provides real descriptions and schemas. Files in `fixtures/` are inserted with `{{file:fixtures/...}}`, so a ticket export can live in its own file.

He writes one `<tool>.md` per tool the cases call. A mock needed by just one case goes in that case's own `mocks/` directory, which uses the same layout.